**Reaching an internal server from Claude Tag with an allow entry**

*Our staging box sits on a private network address. Since `ports` takes anything up to 65,535, I figured an allow entry could open whatever I point it at. Am I wrong?*

Yes, if Claude is running in an environment that Anthropic hosts. There, an allow entry (a Bundle's domain entry whose action is `{"type": "allow"}`) can't grant access to a private network address, so it won't reach your staging box.

Two more things are out of reach in that kind of environment. One is HTTPS on any port other than 443, even though the `ports` field lists numbers from 1 to 65,535. The other is any non-HTTP protocol, such as SSH. The Claude Tag API that manages these entries is in beta and limited to Claude Enterprise organizations.